A login banner or log line printed by an `apiKeyHelper` command, the command Claude Code runs to obtain an API key, makes its output unusable. Versions of Claude Code before v2.1.227 sent whatever the command printed, removing only the surrounding whitespace. From v2.1.227, the terminal panel for the error `Your apiKeyHelper script is failing` describes the problem without echoing the printed text, and it reads `returned output that cannot be used as an API key`.